At a public library, a catalog assistant on the Claude API sends the same long borrowing guide ahead of every patron question. The developer's budget assumes that the stored copy dies five minutes after it is first saved, so it includes a fresh save twelve times an hour.

Claude prompt caching doesn't count down that way. A `cache_control` marker stores the prompt prefix (everything up to the marker) for a time to live, or TTL. Each cache read, meaning a request that reuses the stored prefix, refreshes the entry's timer. The read is billed as a read, and the refresh adds no cost. Both TTLs behave like this:

```json
"cache_control": {"type": "ephemeral"}              // 5-minute TTL (default)
"cache_control": {"type": "ephemeral", "ttl": "1h"} // 1-hour TTL
```

The refreshed lifetime runs from the start of the reading request. As long as patron questions start less than 5 minutes apart, the library's entry stays warm after a single write.